An admin who wants Claude Tag to have more access in a channel shared with another company through Slack Connect can't get it by raising the guest setting. Two values let Claude reply in such a channel, and both produce the same limited access, because Slack Connect channels never go above channel-only access. Switching **How should Claude work in channels with guests** from **Channel only** to **Full access** therefore changes nothing about what Claude can reach in a Slack Connect channel.